**Adding outside context on a company, with or without a toggle**

Daniel, a portfolio manager at a Claude Enterprise customer, has his licensed financial data platforms connected to Claude. He wants his memo to draw on more background about the company than those platforms provide. A colleague told him to flip a switch, but he cannot find one on his screen.

The feature his colleague meant is Web Search. In Claude's investment memo workflow it is optional context: turning it on gives Claude additional context on the company being evaluated. Whether a switch exists depends on the version of Claude. If Daniel sees a Web Search toggle, he should make sure it is turned on. If he has the new Claude experience, there is no web search toggle, because Claude searches the web when it helps, and he has nothing to turn on.